Beta headers give access to experimental features and new model capabilities before they become part of the standard Claude API. Retrying a refused Messages API request on another model within one call is such a feature, so a request with the `fallbacks` field must carry a header for it. Either dated value meets the requirement: `server-side-fallback-2026-06-01` or `server-side-fallback-2026-07-01`. The feature that these headers unlock is server-side fallback.